A developer at an accounting firm assembles an export request for TRES Finance and declares the output format as plain text. The server rejects it with HTTP 400, and no report appears.

According to the tres-report-create skill in the TRES Finance plugin for Claude Code, GraphQL variable types on report triggers are strict. `outputFormat` is `ReportOutputFormat`, `timestamp_*` variables are `DateTime`, and list filters are `[String]`. A wrong type means HTTP 400 and no report. The login history trigger shows a correct declaration:

```graphql
query($exportFormat: String!, $exportName: String!, $outputFormat: ReportOutputFormat) {
  loginHistoryExport(exportFormat: $exportFormat, exportName: $exportName, outputFormat: $outputFormat) {
    success
    reportId
  }
}
```

Params are passed as variables named exactly `exportName`, `exportFormat` and so on. Running the MCP tool `validate_query` before executing catches type mistakes without creating a junk report.